When a client holds something the model portfolio has no counterpart for, the mapping table shows "— none in model" in the model-position cell and rates the fit as orphan. Claude does not choose a stand-in for it. The other two fit values are matched and close substitute, and each row runs from the current holding to the model position to the fit. This table is the output of model-portfolio mapping, Step 3 of portfolio-rebalance-review, a skill in Anthropic's Claude for Financial Advisors plugin.